**What happens to a subagent's worktree once the subagent is done? I don't want Claude Code deleting the changes it just made.**

When a subagent with its own worktree finishes, Claude Code checks that worktree with git. If it finds changed files, untracked files or new commits, the worktree stays until it qualifies for the periodic sweep, the cleanup that removes subagent and background-session worktrees older than your `cleanupPeriodDays` setting. If `git status` is clean and there are no new commits, Claude Code can remove the worktree right away. There is one exception: when your `WorktreeCreate` hook created the subagent's worktree, this git check isn't the path that applies, and you should consult the WorktreeRemove hook documentation instead.